`sts:GetWebIdentityToken` is granted conditionally in the `AnthropicFullAccess`, `AnthropicLimitedAccess`, and `AnthropicReadOnlyAccess` managed policies for Claude Platform on AWS. Two conditions must both hold: the platform's gateway makes the call, and the call names one of Anthropic's two token audiences. A custom IAM policy reproduces the restriction with this statement:

```json
{
  "Effect": "Allow",
  "Action": "sts:GetWebIdentityToken",
  "Resource": "*",
  "Condition": {
    "ForAnyValue:StringEquals": {
      "sts:IdentityTokenAudience": [
        "https://api.anthropic.com",
        "https://platform.claude.com"
      ]
    },
    "StringEquals": {
      "aws:CalledViaLast": "aws-external-anthropic.amazonaws.com"
    }
  }
}
```

Here `aws:CalledViaLast` identifies the gateway, and `sts:IdentityTokenAudience` lists the accepted audiences.